Hand-written HTTP code has been carrying a Ruby pet-adoption site's calls to the Claude API, and the volunteer who inherited it would prefer an official library.

That library is the Anthropic Ruby SDK, published as the `anthropic` gem. It requires Ruby 3.2.0 or higher, so the volunteer checks the version first and then adds the gem to the `Gemfile` with Bundler:

```bash
bundle add anthropic
```

The gem covers what the old code did by hand. Its HTTP transport is `net/http` from Ruby's standard library, and connection pooling comes through the `connection_pool` gem. It also ships with types and docstrings in three formats: YARD, RBS and RBI. After installation, `Anthropic::Client.new` creates a client that reads the key from the `ANTHROPIC_API_KEY` environment variable by default.